Three rounds into designing a secondhand bookshop's homepage with Claude Sonnet 5, the developer is stuck. She typed "don't use that color," then "make it clean and minimal," and each time got another uniform look that later runs kept repeating.

This is typical of generic instructions: they tend to move Claude Sonnet 5 from one fixed palette to a different fixed palette, without producing variety. Two approaches work reliably instead.

The first is to specify a concrete alternative, with real values for the model to follow:

```text
Use a cream background, dark green headings, a serif typeface, and clear horizontal sections.
```

The second suits someone who has no design in mind yet. The prompt has Claude Sonnet 5 propose several distinct visual directions before building, ask the user to pick one, and implement only that one.